**Getting the compaction summary as structured JSON**

*I'd like the summary in my own schema. Can I set `output_config.format` on the compaction call, or force a "save_summary" tool through `tool_choice`?*

Neither works. For on-demand compaction (beta `compact-2026-09-04`), the Claude API rejects a compaction request, meaning one with `"compaction": {"type": "summarize"}`, if it carries any of these:

- `output_config.format`
- `stop_sequences`
- a `tool_choice` of type `any` or `tool`

Leave all three out. The conversation's `tools` still go on the request, along with its `system` and `thinking` settings. What comes back on success is a single signed `compaction` block. To influence the summary's content, use custom `instructions`, which replace the server's summarization prompt and should ask for text only and no tool call.